Farid runs operations for a training company, and two chores keep landing on his desk. He checks Zoom by hand to see whether a class recording is available yet, and he checks again to see whether a new instructor has been added as a user.

Zoom webhooks, which are events delivered over HTTP to an endpoint that his company runs, cover both. The `setup-zoom-webhooks` skill of the partner-built Zoom plugin for Claude (anthropics/knowledge-work-plugins) lists `recording.completed` as the event signalling that a cloud recording is ready, and `user.created` as the event signalling that a new user was added. To receive them, Farid's developer needs a Zoom app with Event Subscriptions enabled, an HTTPS endpoint and a webhook secret token for verification. The handler can tell the two apart by the `event` field in the JSON body.